**`onService:error:detail:` (iOS, Zoom Contact Center)**

`onService:error:detail:` is an iOS callback that is deprecated, according to the Contact Center versioning reference of the partner-built Zoom plugin in Anthropic's knowledge-work-plugins GitHub repository. The reference says to prefer `onService:error:detail:description:`, whose name has one more part, `description:`, at the end. It singles out this change under the heading "iOS Notable Deprecation".

Deprecated:

```
onService:error:detail:
```

Preferred:

```
onService:error:detail:description:
```